**Q: What does the content calendar look like in the social-content-engine skill's Okonkwo example? I'd like to know what each row records.**

The worked example, from Anthropic's small-business plugin, uses six columns: Date, Channel, Path, Theme, Asset type and Angle. Path records how each row gets made: Canva (social), a repurpose of an earlier design, or text-only. The four themes are Useful, Offer, Proof and People.

Three rows from the July calendar for the sample HVAC company show all three paths:

| Date | Channel | Path | Theme | Asset type | Angle |
|---|---|---|---|---|---|
| Jul 8 | Instagram feed | Canva (social) | Useful | Square post | "what that rattling noise means" |
| Jul 8 | Facebook | Repurpose of Jul 8 IG | Useful | 1200×630 | same |
| Jul 11 | Email | Text-only | Offer | Email body | "your plan renews Aug 1" |